Permission problems in a Zoom App show up in three ways, according to the Zoom plugin for Claude. Sometimes nothing is reported: an API call fails silently because a required OAuth scope was never added on the Scopes tab of the Zoom Marketplace. Sometimes one method breaks, as `runRenderingContext` does until the string `'runRenderingContext'` is among the capabilities given to `config()`. In the third case the Zoom Apps SDK names the problem with the code `PERMISSION_DENIED`, and the fix needs two edits, one to the `config()` capabilities and one to the Marketplace scopes.